Existing sessions with async tools in Claude Managed Agents (beta) aren't affected if Anthropic stops offering async tools for new sessions: they keep them. The change shows up at creation instead, where a request with `async_tools` can fail with status 400, the code `async_tools_unsupported`, and a message containing `is not available for this session`. For those new requests, omit `async_tools` or contact support.